**Q: What counts as "robustness" for a binder design in binder-gauntlet, and do lead designs get anything extra?**

Section 4, Robustness, of the dossier template in Anthropic's binder-gauntlet skill reports three kinds of result for every design. Pose persistence across seeds and models is given as a contact-persistence fraction and a pose RMSD spread, where RMSD is root-mean-square deviation between structures. Next comes the self-association co-fold result, in which the binder is predicted together with itself. The third is the monomer refold, reported as pLDDT (a prediction-confidence score) and RMSD.

Leads do get an addition. For those designs the dossier lists proposed binding-dead mutant(s), variants intended to abolish binding, together with their re-predicted scores.